**Q: What does deal-team-summary read before drafting a brief?**

The deal-team-summary skill, from the corporate-legal plugin in Anthropic's anthropics/claude-for-legal repository, tells Claude to load three sources of context.

1. The Deal team briefing section of the practice profile, which covers cadence, format and what the business reads:
```
~/.claude/plugins/config/claude-for-legal/corporate-legal/CLAUDE.md
```
2. The deal's own context file, which gives the deal lead and the timeline:
```
~/.claude/plugins/config/claude-for-legal/corporate-legal/deals/[code]/deal-context.md
```
3. The current findings from the output of diligence-issue-extraction, the skill whose accumulated findings the brief summarizes.

In the second path, `[code]` is a placeholder for the particular deal.